Six components cover six tasks in one Claude marketplace plugin for privacy work. Learning the user's practice falls to cold-start-interview, and changing the practice profile later falls to customize. Data Processing Agreements go to dpa-review, Data Subject Access Requests to dsar-response and Privacy Impact Assessments to pia-generation, while matter-workspace keeps clients' contexts apart. These are the six included items that the listing names for the Privacy Legal plugin.